**Code review: context tracking for a Claude Sonnet 4.6 chat service**

The service uses the Claude API with prompt caching and thinking. The Python function under review estimates how full the context window is, using numbers taken from a response's `usage` field.

```python
def window_used(input_tokens):
    # cached tokens and thinking don't take up window space
    return input_tokens
```

**Comment 1: cached tokens are missing.** Prompt caching spreads the input count over `input_tokens`, `cache_read_input_tokens` and `cache_creation_input_tokens`. Each of the three counts against the window, so the input figure must be their sum.

```python
def input_in_window(input_tokens, cache_read_input_tokens,
                    cache_creation_input_tokens):
    return (input_tokens + cache_read_input_tokens
            + cache_creation_input_tokens)
```

This sum covers input only, and the turn's output needs room on top of it.

**Comment 2: the remark about thinking is wrong.** Thinking tokens do occupy the window. They also fall within `max_tokens`, are billed as output tokens, and count toward rate limits. A fixed allowance would be unreliable under adaptive thinking, where Claude sets its thinking allocation dynamically and usage differs between requests.

**Comment 3: earlier thinking persists on this model.** Claude Sonnet 4.6 and later Sonnet models retain thinking blocks from previous assistant turns by default, and the blocks count like any other input. The same holds for Claude Opus 4.5 and later Opus models, Claude Haiku 5.5, Claude Fable 5.2, 5.1 and 5, and Claude Mythos 5.2, 5.1, 5 and Mythos Preview. If the team wants old blocks removed, thinking block clearing can override the default, and it can equally override a default of stripping.